# How to call the compliance review endpoints from the Anthropic Rust SDK

Compliance review is a beta area of the Anthropic Rust SDK (anthropic-sdk-rust), reached through `client.beta().compliance().review()`. It branches into three accessors: `cases()`, `notices()` and `items()`. Each offers a different set of methods, so choose the call by the resource you want.

**List notices.** `notices()` has one method only, `list(NoticeListParams)`. It sends `GET /v1/compliance/review/notices`, and awaiting it returns `Page<BetaComplianceReviewNotice>`.

**List or fetch cases.** On `cases()`, call `list(CaseListParams)` for `GET /v1/compliance/review/cases`, which returns `Page<BetaComplianceReviewCase>`. For a single case, `retrieve(CaseRetrieveParams)` sends `GET /v1/compliance/review/cases/{case_id}` and returns one `BetaComplianceReviewCase`.

**Respond to a case.** `respond(CaseRespondParams)` sends `POST /v1/compliance/review/cases/{case_id}/respond`. What comes back is a `BetaComplianceReviewCase`, the same type that `retrieve` produces. This is the only POST among the five compliance review methods.

**Fetch an item.** `items()` also has a single method, `retrieve(ItemRetrieveParams)`, which maps to `GET /v1/compliance/review/items/{item_id}` and returns `BetaComplianceReviewItem`. Items cannot be listed, because the SDK provides no list method for them.

In the calls below, each argument is an already built params struct of the type named in the comment.

```rust
// NoticeListParams -> Page<BetaComplianceReviewNotice>
client.beta().compliance().review().notices().list(notice_params).await

// CaseRespondParams -> BetaComplianceReviewCase
client.beta().compliance().review().cases().respond(respond_params).await

// ItemRetrieveParams -> BetaComplianceReviewItem
client.beta().compliance().review().items().retrieve(item_params).await
```

Notices and items are opposites in shape: notices support `list` without `retrieve`, and items support `retrieve` without `list`.